**Got "Nearly out of inodes:" in Claude Code. I deleted one huge archive and figured that would cover it. Will it?**

One deleted file gives back one inode, however large it was. Every file consumes a single inode whatever its size, so for this message the count of files you remove is what matters.

Claude Code saves Bash and PowerShell command output under its temporary directory, and the message names that directory. Delete many files on the volume that holds it, then have Claude run the command again. On macOS and Linux you can see the number of free inodes with `df -i` and the directory from your message:

```bash
df -i /tmp/claude-501
```